At most 49 positions can be filled when a Zoom Meeting SDK app sets the gallery video order on Windows. Counting starts at zero: a participant meant for the gallery's first slot gets position 0, and the next slot is position 1. The partner-built Zoom plugin's `video-advanced.md` guide states this limit and numbering for the second argument of `AddVideoToOrder(userId, position)`, a method of `ISetVideoOrderHelper`.

```cpp
// Position 0 = first slot in gallery
orderHelper->AddVideoToOrder(hostUserId, 0);
```